**Q: All the Claude models I tested pass my eval. Tiebreaker?**

Choose on cost per completed task. That's the rule in Claude Academy's Introduction to Evals course once every model clears the accuracy floor, the minimum eval score you require before using a model.

Start with run cost, the price of one model's pass through all the cases. Divide it by the number of correct answers:

cost per completed task = run cost ÷ correct answers

For example, in the course's August 2026 demo, Claude Haiku 4.5 had a run cost of $0.0468 at August 2026 standard prices and answered all 50 cases correctly, giving $0.0009 per completed task, the lowest of the three models tested. Newer models will give different results.